**Q: So our Zoom app stopped authorizing this week, and between two logs I've got one error saying the app is disabled and another saying a token is disabled. What do these mean, and who fixes them?**

They are separate Zoom OAuth errors, and both lead to Zoom, according to the error reference in the Zoom plugin, a partner-built Claude plugin for Zoom integrations.

Error 4717, "The app has been disabled", means the app itself has been disabled. The guidance is to contact Zoom support to enable the app.

Error 4738, "The token is disabled by admin.", means an admin turned off pre-approval for the related app for users under an account. For that one, the guidance is to contact Zoom for further support.